Who is making a request gets settled at the start of a session in the anthropics/commerce-agents demos. On the storefront, the session is opened by naming one of the profiles in `data/users.json` through `POST /api/session`. On the merchant side there is a single merchant per process, and the session binds to it. Later requests send only the session id, from which the routes read the principal, meaning that profile or merchant. The id travels in the `X-Session-Id` header.